# Anatomy of a `skill://` URI in the MCP Skills Extension

An Agent Skill is a directory of workflow instructions for an agent, with a `SKILL.md` file at its root. SEP-2640, the Skills Extension proposal for the Model Context Protocol (MCP), was created on 2026-04-23 and has Final status. It records the design as accepted, and the current MCP specification governs later changes. Under this design, every file in a skill directory becomes a separate MCP resource. Servers SHOULD give those resources URIs in the `skill://` scheme:

```
skill://<skill-path>/<file-path>
```

The two halves answer different questions. `<skill-path>` says where the skill directory sits in the server's skill namespace, using one or more segments separated by `/`. One segment is enough (`git-workflow`), and any depth is allowed (`acme/billing/refunds`). `<file-path>` picks out one file relative to the skill's root, again with `/` as the separator, as in `skill://pdf-processing/scripts/extract.py`.

The last segment of `<skill-path>` MUST equal the `name` declared in the `SKILL.md` frontmatter. Agent Skills already requires `name` to match the parent directory name, and the URI rule mirrors that. A client can therefore read the skill's name off the URI without opening the frontmatter.

Whatever precedes the name is an organizational prefix that the server chooses. It MAY reflect domain, team, version or any other axis.

| URI | Prefix | Name |
| - | - | - |
| `skill://acme/billing/refunds/SKILL.md` | `acme/billing` | `refunds` |
| `skill://git-workflow/SKILL.md` | none | `git-workflow` |

The segments are held to different standards. The final one MUST satisfy the Agent Skills naming rules. The first SHOULD be a valid RFC 3986 `reg-name`, and any other prefix segments SHOULD be valid URI path segments. Nothing more is required of the prefix.